Before his team adds a new Claude plugin, an engineering manager writes up an inventory of every tool it exposes, including the ones unrelated to its headline feature. He is reviewing TheySaid, the Claude marketplace plugin that runs AI-powered usability tests on live apps, prototypes and designs. Beyond the tools for launching tests and analyzing projects, TheySaid's listing names five more:

```
company_data
contact_list
contact_detail
org_documents
ping
```

His inventory therefore needs these entries alongside the testing and analysis tools. Two of them, `contact_list` and `contact_detail`, are named for contacts; `company_data` and `org_documents` are named for company data and organization documents; and `ping` completes the set. The marketplace listing gives the tool names without describing their parameters.